The `mcp-tunnel` Secret is where the setup component of a Claude Enterprise MCP tunnel on Kubernetes stores its certificate authority (CA) and the proxy's server certificate under the setup token option. The install runs that component first. Because the CA key sits in the deployment, anyone who can read Secrets in the namespace can read it. The name assumes an install called `mcp-tunnel`.